Maintainers, as defined for the Model Context Protocol (MCP) project by SEP-932, are responsible for specific components such as SDKs or documentation. Core Maintainers, the level above them in the hierarchy, appoint them. A Maintainer has write/admin access to their own repositories and may establish processes specific to their component. SEP-932 is the Specification Enhancement Proposal on governance created on 2025-07-08; it has Final status and does not reflect later changes.